Why did the bill for a documentary studio's subtitle fixer go up when the corrected files look the same as ever? The agent recently moved from Claude Fable 5 to Claude Fable 5.1, and its logs show long caption files written out in full to adjust a couple of lines.

Claude Fable 5.1 is more likely than Claude Fable 5 to rewrite an entire text file in place of a targeted edit. The resulting file is usually the same, so the drawback is mainly more output tokens and time. The exceptions are short files and files where most of the content changes. Long captions with small fixes fit neither exception, so the developer appends this to the system prompt or the first user message:

```text
The number of tokens used to edit files is best minimized, all else being equal. Therefore, when it will not affect the end result, try to surgically edit a file rather than rewrite the entire thing.
```